`hasUserConfig` and `requiredByOrganization` are booleans in Claude Code's `claude plugin list --json` output. `hasUserConfig` is present and `true` when the plugin loaded and its manifest declares `userConfig` options. A plugin that failed to load never has it, whatever its manifest declares. It requires v2.1.285 or later. `requiredByOrganization` is present and `true` for a plugin synced from claude.ai that your organization requires, and it needs v2.1.335 or later.

```bash
claude plugin list --json
```